# Questions and answers: Claude Tag and VS Code in the Claude Code 2.1.290 changelog

The changelog for Claude Code 2.1.290 listed changes to Claude Tag, which people use by mentioning Claude in Slack, and to the VS Code extension.

**How is fast mode turned on in a Slack thread?**
Mention Claude with the first command below to switch the thread to fast mode, and with the second to switch back.

```
!fast
!fast off
```

**Does fast mode change the model?**
It can. The thread is moved to Opus if needed.

**How can someone tell that it is on?**
Replies show (fast) for as long as fast mode is active.

**How long can channel instructions be?**
The limit became 8,192 characters, counted as characters instead of bytes, so that non-English text gets the same room. The Configure page gained a character count beside Save.

**Must a custom connection allow a whole host?**
No. An optional Path prefixes field was added to the creation of a custom connection in an access bundle. Its allow rule can then cover only those paths.

**Why do messages in VS Code show timestamps?**
Release 2.1.290 made them show by default. The Claude Code: Show Message Timestamps setting turns them off.

**What was added for plugin marketplaces in VS Code?**
The Manage plugins dialog gained a way to review and run a marketplace's install or update command.